**Not sending tokens the model may never need**

A Claude API agent might start every request with a full underwriting manual, restated tool definitions and twelve tool schemas. Prompt caching lowers the price of repeating that material, yet the tokens still go to the model. A further step is to supply only what is essential at the start and leave the rest accessible for when it becomes relevant. That approach to managing input tokens is called progressive disclosure.